A Claude Enterprise administrator who selects `http/protobuf` for a custom OpenTelemetry collector may still see OTLP/JSON arrive from the Claude for M365 add-ins for Excel, PowerPoint, Word, and Outlook. Until Anthropic turns on Protobuf export for that organization, `http/protobuf` and `http/json` both produce OTLP/JSON. One of the two values must still be chosen, because the Claude admin console requires the setting that holds it, `otlp_protocol`.